A hotel's front-office manager wants the automated answering setup on the main line adjusted by a script, and asks the hotel's IT contractor how to read and change it. In the Zoom Phone API, the relevant tag is IVR, and it works through an auto receptionist identified by `autoReceptionistId`. The Phone reference file of the Zoom plugin, in Anthropic's knowledge-work-plugins repository, lists exactly two IVR operations, and both share one path:

```
GET   /phone/auto_receptionists/{autoReceptionistId}/ivr   getAutoReceptionistIVR
PATCH /phone/auto_receptionists/{autoReceptionistId}/ivr   updateAutoReceptionistIVR
```

GET retrieves the auto receptionist's IVR, and PATCH updates it. The contractor can call `getAutoReceptionistIVR` to see the current setup and then `updateAutoReceptionistIVR` to change it, prefixing the path with the base URL `https://api.zoom.us/v2`. No create or delete operation appears under the IVR tag.